**I pay for Claude Pro, so my API calls are covered too, right?**

No. The Claude Pro plan is a subscription for the Claude chat experience, and it does not include API usage through the Claude Console. The two are paid for separately.

If you want both Pro's enhanced Claude features and the Claude API, keep your Pro subscription for chat, then set up Console access and pay for API usage there. For example, if you chat with Claude in the app and also want a script of yours to call the Claude API, the script's usage is a separate cost that Pro doesn't cover.